# Changing the model on an agent that has skills

Swapping the `model` value in an agent definition raises one question first: does the new model support skills? In Claude Managed Agents, skills are file-based packages of domain expertise, and the feature is in beta. Start from this Python SDK definition, which gives one agent both Anthropic's pre-built Excel skill and a custom skill from the workspace.

```python
import anthropic

client = anthropic.Anthropic()

agent = client.beta.agents.create(
    name="Financial Analyst",
    model="claude-opus-5-6",
    system="You are a financial analysis agent.",
    skills=[
        {"type": "anthropic", "skill_id": "xlsx"},
        {
            "type": "custom",
            "skill_id": "skill_01AbCdEfGhIjKlMnOpQrStUv",
            "version": "latest",
        },
    ],
)
```

**Staying in the Claude 5 generation.** Besides `claude-opus-5-6`, the supported Opus IDs are `claude-opus-5-5` and `claude-opus-5`. Sonnet offers `claude-sonnet-5-6`, `claude-sonnet-5-5` and `claude-sonnet-5`, and Haiku offers `claude-haiku-5-5`. Fable is supported as `claude-fable-5-2`, `claude-fable-5-1` and `claude-fable-5`, with Mythos as `claude-mythos-5-2`, `claude-mythos-5-1` and `claude-mythos-5`.

**Using the preview model.** `claude-mythos-preview` supports skills too.

**Going back to the Claude 4 generation.** Six IDs qualify. Four are Opus models: `claude-opus-4-8`, `claude-opus-4-7`, `claude-opus-4-6` and `claude-opus-4-5-20251101`. The remaining two are `claude-sonnet-4-6` and `claude-haiku-4-5-20251001`.

Compare the intended ID with these lists character by character. The Opus 4.5 and Haiku 4.5 IDs include a date suffix, whereas the other supported IDs do not. For instance, a team moving the analyst to a Haiku model can pick between `claude-haiku-5-5` and `claude-haiku-4-5-20251001`, and one moving to Sonnet has four choices across the two generations.